A teaching assistant named Tomás is preparing a workshop on turning everyday questions into database queries with Claude. He needs a lesson to follow, example files to practice on, and a way for students to check how well the results hold up.

All three come with the Text-to-SQL with Claude guide in the Claude Cookbooks, found in `capabilities/text_to_sql` in Anthropic's claude-cookbooks GitHub repository. The folder has three parts:

- `guide.ipynb` is the main tutorial notebook.
- `data/` holds data files for examples and testing.
- `evaluation/` holds evaluation scripts that use Promptfoo.

Tomás teaches from `guide.ipynb` and points students to `data/` for practice. For the checking step, he reads `evaluation/README.md`, because the evaluation instructions are kept in that file.